A junior tester signs in to a demo shop as an ordinary customer, sees no staff tools on the screen, and wonders whether hiding them is all the protection required. For tinyshop, the sample shop in Anthropic's claude-cookbooks repository, `RULES.md` says it is not. Rule 34 reads: "The staff panel shows only to staff and admins. The server checks every action anyway."

What the server has to enforce comes from the first two rules. A customer reads only their own orders, staff and admins read any order, and nobody else reads any order. Only staff and admins may refund, import, or export data about more than one customer. The tester should therefore also send requests as a customer, asking for another customer's order or for a refund, and confirm that they are refused. Rule 28 gives 403 as the answer to a forbidden action.